The EasyPost plugin, according to its Claude marketplace listing, "brings shipping intelligence into Claude." The listing names three things that a user with a connected EasyPost account can see: where their packages are, what they paid, and how their account is set up. All three are said to be visible without leaving the conversation with Claude.